An analyst with a financial model open in Excel may need to understand a formula, try a different scenario while keeping dependencies intact, or find where an error originates. These tasks can be done with Claude inside the spreadsheet, including on a model that Claude built and the analyst downloaded, and every calculation comes with citations at the cell level. The product for this is Claude for Excel, which all paid plans include.